Avoiding the automatic tool use system prompt on the Claude API takes more than changing one setting. As long as a request supplies one tool or more, the prompt that enables tool use is counted. A Claude Sonnet 4.6 request with a tool defined adds 497 tokens whether `tool_choice` is `auto` or `none`. The one combination listed at 0 additional system prompt tokens has two conditions together: no `tools` are provided, and the tool choice is `none`.